The tests for a language-tutoring app call the live Claude API. They need a real key, and the assertions break whenever the reply is worded differently. The developer, working in Rust, wants fixed answers and a way to inspect what her code sent.

The `test-util` feature of the Anthropic Rust SDK (in beta) adds a mock client for tests. It is a Cargo feature, an optional part of the crate, enabled with `cargo add anthropic --features test-util`. She queues responses on the mock, then checks the requests that it recorded:

```rust
use anthropic::{
    transport::mock::MockHttpClient,
    types::messages::{Message, MessageCreateParams, MessageParam, Model},
};

#[tokio::main]
async fn main() -> anthropic::Result<()> {
    let api = MockHttpClient::new();
    api.push_message(Message::mock("Hola!"));

    let params = MessageCreateParams::builder()
        .model(Model::ClaudeOpus5_6)
        .max_tokens(1024)
        .messages([MessageParam::user("Greet me in Spanish")])
        .build();
    let message = api.client().messages().create(params).await?;

    assert_eq!(message.text(), "Hola!");
    assert_eq!(api.last_request().json()["max_tokens"], 1024);
    Ok(())
}
```

Here `push_message` sets the reply, and `last_request` exposes the outgoing JSON.